**Preserved thinking: which Claude models have it**

Preserved thinking is a Claude API behavior in which each `thinking` block stays tied to the conversation that produced it, and the API checks that tie when the block is sent back. The models that currently have it are Claude Fable 5.2, Claude Mythos 5.2, Claude Fable 5.1, Claude Mythos 5.1, Opus 5.5 and later, Sonnet 5.5 and later, and Claude Haiku 5.5. A harness, meaning the application code that builds each request, should keep conversations with these models append-only: new content is added at the end, and content already sent stays unchanged.